Oren runs a one-person consultancy and is scripting a research helper. To guess whether Claude has finished or wants a function run, his script scans the reply for phrases like "let me check". The tool use loop in the Claude Cookbook recipe "Tool search with embeddings" (November 24, 2025) needs no guessing, because it branches on `response.stop_reason`, the field that says why the response ended. On `"end_turn"` it prints the text blocks as the final answer and stops. On `"tool_use"` it processes the tool calls and collects their results. In the Python SDK:

```python
if response.stop_reason == "end_turn":
    for block in response.content:
        if block.type == "text":
            print(f"ASSISTANT: {block.text}")
    break

if response.stop_reason == "tool_use":
    tool_results = []
```

Any other value is printed as an unexpected stop reason and ends the loop. The recipe uses `claude-sonnet-5-5` and the beta header `advanced-tool-use-2025-11-20`.